**Tunnel `transport` and relay `token` in the MCP tunnels beta (PHP SDK)**

`transport` is a read-only object that version 0.53.0 of the Anthropic PHP SDK added to Tunnel on 2026-09-30. Tunnel belongs to the MCP (Model Context Protocol) tunnels feature, which was in beta at that release. The same version began returning the relay `token` in the response to creating a tunnel, and that token is one-time.